A new procurement associate at an engineering firm suspects that someone assessed this translation agency a few years ago. He also doesn't yet know the firm's purchasing rules or how large a purchase must be before it needs approval.

The `/vendor-review` skill in Anthropic's Operations plugin (anthropics/knowledge-work-plugins) can find both, on one condition: a knowledge base connector must be connected. The skill refers to it by the placeholder `~~knowledge base`. When it is connected, the skill searches for existing vendor evaluations, contracts and performance reviews. It also pulls procurement policies and approval thresholds.

The associate runs `/vendor-review` with the agency's name, and the earlier records and the firm's rules can inform the review. Without that connection the command still works standalone, relying on the context and details that he provides. The skill points to CONNECTORS.md for checking which tools are connected.